**Advisor cache keeps missing since I added `clear_thinking`. Is the advice degraded too?**

*Context editing plus advisor caching. Misses every turn. Fix?*

Set `keep: "all"` in your `clear_thinking` configuration. `clear_thinking` is a context editing option, and its `keep` value determines which thinking is retained. With the Claude API's beta advisor tool, any `keep` value besides `"all"` shifts the transcript quoted to the advisor model on each turn. The advisor-side cache, enabled through `caching` on the tool definition, depends on a stable prefix, so it misses.

The damage is limited to cost: the quality of the advice stays the same. Using `"all"` keeps the advisor's cache stable.